**Code review: refusal check in a Claude Managed Agents event handler (Python)**

The submitted function receives a Claude Managed Agents session event that has been parsed into a Python dictionary, and decides whether the turn was refused. A refusal here means that a safety classifier declined the request.

```python
def turn_was_refused(event):
    return event["stop_details"]["type"] == "refusal"
```

**Problem 1: it crashes on normal turns.** In Managed Agents, `stop_details` is `null` for every turn that wasn't refused. After JSON parsing that value is `None`, and indexing `None` with `["type"]` raises a `TypeError`. Any turn that finished without a refusal breaks this function.

**Problem 2: it looks at one field out of two.** The refusal can show up in `stop_reason.type` or in `stop_details.type`, and sometimes just one of them shows it. If `stop_reason.type` is the sole indicator, this function never reports the refusal correctly.

**Suggested replacement:**

```python
def turn_was_refused(idle_event):
    """idle_event: a session.status_idle event as a dict."""
    stop_reason = idle_event.get("stop_reason") or {}
    stop_details = idle_event.get("stop_details") or {}
    return (
        stop_reason.get("type") == "refusal"
        or stop_details.get("type") == "refusal"
    )
```

The `or {}` guards handle a `null` value, and the final `or` returns `True` when at least one of the two types is `refusal`.

**A note on the call site.** Call this from the branch that handles `session.status_idle`, since that event is how Managed Agents reports a refusal. The parameter was renamed to `idle_event` to make that expectation visible to the next reader.